**The click that failed during a coffee break**

Marguerite, a translator at an agency, uses a glossary tool that she added to Claude Desktop on 3P as a local MCP server. She pressed the update button in its interactive panel and left her desk. When she came back, nothing had been updated. On a colleague's older installation, the same button never works and shows no question.

The panel is an MCP App, a widget that the server returns in place of plain text. The agency's settings set that tool to `ask`. When the widget of a user-added local server calls such a tool, Claude Desktop 20.3155.0 or later asks the user about each call and refuses it if the user doesn't allow it within 45 seconds. Versions before 20.3155.0 refuse the call without asking.

Marguerite needs to stay and allow each call in time. Her colleague needs 20.3155.0 or later to be asked.